**Someone sent me a chat message with the principal name to put in our KMS key policy for Claude. Fine to paste it in?**

Don't take it from the message. For customer-managed encryption keys (CMEK) on Claude Platform on AWS, use only the principal name that Anthropic publishes in its documentation, never one that arrives by email or chat. The key policy gives access to the AWS service principal `aws-external-anthropic.amazonaws.com`, written like this in a policy statement:

```json
"Principal": {
  "Service": "aws-external-anthropic.amazonaws.com"
}
```

Note that it goes under `Service`, because it is a service principal. The policy grants the named principal access to your key, so copy the name from the published CMEK setup page for Claude Platform on AWS.